The fields `id`, `type`, `organization_uuid` and `organization_id` of an Anthropic Compliance API Security posture activity are copied unchanged when the activity is mapped to the Open Cybersecurity Schema Framework (OCSF) 1.6.0. The rule applies to every event.

| Activity field | OCSF attribute |
| --- | --- |
| `id` | `metadata.uid` |
| `type` | `metadata.event_code` |
| `organization_uuid` | `metadata.tenant_uid` |
| `organization_id` | `unmapped.organization_id` |